Ben administers Claude Tag for a logistics company and wants to lock down Claude's Amplitude access before anyone can try it. His first idea is to save the keys and tighten the settings a few minutes later.

That order leaves a gap. A saved credential works with every HTTP method wherever the connector is on, and the first Amplitude credential added on the **Claude's connectors** tab is on in every workspace and channel as soon as it is saved.

A new bundle closes the gap, because a bundle applies nowhere until places are added to it. Ben goes to **Organization settings > Claude Tag > Bundles**, clicks **Add**, enters a name such as `Amplitude`, and clicks **Create**. On the bundle's page he adds the Amplitude connector, restricts the key pair to `GET` requests, and only then chooses the workspaces or channels where it applies.